**Containment Escape rule in Claude Code auto mode**

The Containment Escape rule was added to auto mode, one of Claude Code's permission modes, in version 2.1.257 (September 1, 2026). It covered three kinds of action: fetching cloud metadata credentials, evading egress restrictions, and reaching across tenants. With the rule in place, auto mode no longer approved these automatically. The exception was an environment that marks such actions as expected.